**Q: Could we sidestep the thinking-signature check by moving our agent to a cloud provider instead of fixing our transcript trimming?**

It won't help. The preserved-thinking check, which invalidates thinking blocks once the conversation before them is edited, also runs on Amazon Bedrock, Claude Platform on AWS, Google Cloud and Microsoft Foundry. Your trimming is still an edit there. What may differ is your ability to test it. The controls (`drop_block`, `error` and the related betas) aren't guaranteed everywhere: a platform that offers a beta uses the same name for it, but each beta lists its own supported platforms. Confirm availability for the platform you'd move to, checking that platform's own documentation when the beta doesn't list it, before planning around the controls.